**My understanding is that the Adobe Workfront plugin for Claude has tools specifically for documents, not just for projects and tasks. Is that right?**

That's right. Four of the tools listed for the Adobe Workfront plugin in the Claude marketplace relate to documents, and all four sit in the group whose names start with `approvals_`:

- `approvals_find_document_version_by_name`
- `approvals_get_document_by_version_id`
- `approvals_get_documents_by_project`
- `approvals_resolve_document_scope`

Going by the names, the first finds a document version by its name, the second gets a document by a version ID, the third gets documents by project, and the fourth resolves document scope. The listing gives these tool names without describing their parameters.